**The Claude API rejected my browser call with a CORS 401. Can the message tell me what kind of setting is responsible?**

Read how it ends. The message begins `CORS requests are not allowed for this Organization` and continues in one of two ways:

- `because of custom retention settings` appears only for data retention arrangements, such as zero data retention (ZDR).
- `because of its settings` appears for every other setting that blocks browser requests.

In both cases the blocking setting sits on your organization or workspace, the request was recognized by the `Origin` header that browsers add, and your credential isn't at fault. The ending narrows down the cause without changing the fix: send the request from your own back end, because no change to the browser request gets it through.